**The "Don't" list in StockPilot's CLAUDE.md**

StockPilot's CLAUDE.md, which instructs Claude Code during the Code with Claude 2026 workshop on decomposing an inventory agent, contains three prohibitions. Claude Code should not lecture before the learner has asked anything. It should not refuse edits in order to "make them learn," a rule the file sums up as "Explain-then-do, not gate." And it should not do all four of the workshop's cycles in one turn if the learner only asked for cycle 1.